**The model for verified cyber and life sciences organizations**

Organizations working in cyber or life sciences that take part in Anthropic's verification programs have a model offered for them under its own name. The programs are the Cyber and Life Sciences Verification Programs, and the model is Claude Mythos 5.2. Anthropic states that it is the same model as Claude Fable 5.2, the one positioned for the hardest, longest-running technical work.